# Troubleshooting: a role's permission list from the Claude API looks incomplete

**Symptom.** A call to the Claude API's List Compliance Role Permissions endpoint (`GET /v1/compliance/organizations/{org_uuid}/roles/{role_id}/permissions`) succeeds, but it shows fewer permissions than you expected the role to have.

**First check: did you read past `data`?** The response object has three fields: the `data` array of permissions, the boolean `has_more`, and `next_page`, which is a string or null. A client that reads only `data` can miss the signal that the list continues. When `has_more` is `true`, more records exist beyond the set you received.

**Second check: what is `limit`?** The optional `limit` query parameter caps the number of results in one response. Left unset, it is 500. It accepts values from 1 to 1000, so a small value shortens each response, and no allowed value returns more than 1000 permissions at once.

**Fix.** Take the token from `next_page` and send it as the optional `page` query parameter in the next request. That request returns the following page of results. Continue the same way for as long as `has_more` reports further records.

**If the follow-up request was built by hand.** The `page` parameter is a string token that comes from a previous response's `next_page` field. It is opaque, meaning that the client should pass it back without parsing or interpreting what is inside. Anthropic may change the token's format without notice, so logic that depends on its contents can stop working.